`client.Beta.Environments.Create` and `client.Beta.Agents.Create` come first when Claude Managed Agents (beta) is set up from C#. Each call returns an object with an `ID` property. `client.Beta.Sessions.Create` comes afterward and takes both values: the agent's ID as `Agent` and the environment's ID as `EnvironmentID`. Here `agent` and `environment` hold the results of the two earlier calls.

```csharp
var session = await client.Beta.Sessions.Create(new()
{
    Agent = agent.ID,
    EnvironmentID = environment.ID,
});
```